In the commercial-legal plugin (anthropics/claude-for-legal), the cold-start interview asks for the user's role, and that answer sets the work-product header on every /review, /amendment-history and /renewal-tracker output. A lawyer gets "PRIVILEGED & CONFIDENTIAL — ATTORNEY WORK PRODUCT". A non-lawyer gets "RESEARCH NOTES — NOT LEGAL ADVICE", and the outputs themselves are also framed as research.